Seven tools make up one pharmaceutical intelligence connector in the Claude marketplace. Two of them name drugs, `search_drugs` and `get_drug`, and two name trials, `search_trials` and `get_trial`. Another pair names companies, `search_drug_companies` and `search_trial_companies`, and the last is `generate_chart`. This set of tools belongs to AdisInsight, the connector for Claude that is powered by Springer Nature.